The secret store of MCP Inspector v2, the developer tool for Model Context Protocol servers, holds these values:

* acquired OAuth access, refresh and ID tokens, subject to `MCP_INSPECTOR_PERSIST_TOKENS`;
* identity provider (IdP) session tokens from enterprise-managed authorization;
* each server's OAuth client secret and the enterprise IdP client secret;
* dynamically registered client secrets and their registration access tokens;
* the `env:` values of each stdio server.

`headers` are not on the list and stay in `mcp.json` as written.